A web agency runs client storefronts written in PHP and a warehouse back end written in C#. Both codebases call the Claude API through hand-written HTTP wrappers, and the developers are tired of maintaining two home-made clients.

Anthropic publishes an SDK, a client library for the Claude API, for each of these languages. The PHP SDK launched in beta on August 27, 2025, and lives on GitHub at `anthropics/anthropic-sdk-php`. The C# SDK followed in beta on September 8, 2025, at `anthropics/anthropic-sdk-csharp`. The storefront team can adopt the PHP library from https://github.com/anthropics/anthropic-sdk-php, and the warehouse team can take the C# library from https://github.com/anthropics/anthropic-sdk-csharp. Both were labeled beta at launch.